**Q: I assume I can add the LogMeIn Resolve connector to Claude and try it out without having a Resolve account. Correct?**

No. The LogMeIn Resolve connector, listed in the Claude marketplace on claude.com, requires a LogMeIn Resolve account. Its purpose is to bring your own Resolve environment into Claude. Resolve is a unified endpoint management (UEM) and remote monitoring and management (RMM) platform, so that environment covers things like your devices, alerts and tickets. Once connected, you can ask about your device fleet in plain language and act on the answer in the same place. The connector works on behalf of the signed-in technician and within that person's existing Resolve permissions.